**`scripts/sync-agent-skills.py`**

`sync-agent-skills.py` is the script in anthropics/financial-services that propagates skill changes into the agent bundles, meaning the bundled skill copies in `agent-plugins/<slug>/skills/`. Skills are edited in `vertical-plugins/`, where their sources live. After the edit, the script is run from the repository:

```
python3 scripts/sync-agent-skills.py
```

The order is fixed by the repository's CLAUDE.md: edit in `vertical-plugins/` first, then sync.